Priya is a product manager at a small logistics startup. Her team now produces features with AI faster than ever, yet she worries that nobody owns the result from the customer's first complaint to the release. She wants training that improves her use of AI without handing that responsibility away.

AI Fluency for Builders, a Claude Academy course, is aimed at this need. Its audience is builders, meaning product people, engineers and makers. It develops practical skills for collaborating with AI, with the goal of increasing impact and efficiency while the builder keeps ownership of the full arc from problem to shipped solution. Priya would work through real builder tasks, from framing a customer problem to shipping a product, and consider what it means to integrate AI responsibly across that arc. The course covers foundational concepts only lightly, so AI Fluency: Framework & Foundations should come first if she wants deeper understanding.